Suppose a C# project was built on the community client from tryAGI, installed as `Anthropic` version 3.X or earlier, and the team wants to stay on that client. The fix is to point the package reference at `tryAGI.Anthropic`, the NuGet package where the community SDK moved. The change is needed because the plain `Anthropic` name, at versions 10 and up, delivers Anthropic's official C# SDK for the Claude API.